Effort `high` is the ceiling for running Claude Opus 5 without thinking (Claude's internal reasoning). At that level or below, the Claude API accepts a request that turns thinking off; at `xhigh` or `max`, the same request fails with a 400. A Go program that hits this error can drop `Effort` under `OutputConfig` to `high` or lower, or stop disabling thinking. In the Anthropic Go SDK, the value subject to this limit is the union's `OfDisabled` variant:

```go
off := anthropic.ThinkingConfigParamUnion{OfDisabled: &anthropic.ThinkingConfigDisabledParam{}}
```